An accounting tool reconciles invoices against bank lines, one lookup at a time, using Claude Opus 5.6 in the Messages API. Someone on the team added a cleanup step that deletes a thinking block here and there before the next request goes out. Afterward, much less of each request was served from the cache.

Interleaved thinking explains the size of the loss. It is the reasoning that Claude does between tool calls, and it is on by default in the Messages API as part of adaptive thinking. Because more thinking blocks end up between the tool results, dropping or clearing one of them invalidates more of the cache.

The fix is to remove the cleanup step. When the code returns the next tool result, it should send Claude's previous response back whole, with its thinking blocks included.